**Turning a quarterly report into a deck**

A finance analyst named Dev has a long quarterly report and a page of meeting notes, and he needs a presentation for the leadership review. He has seen teammates build prototypes in Claude Design and assumes that the same tool makes decks.

Presentations have their own tool, Claude Slides. Claude Design covers designs, prototypes, and interactive microsites, while Claude Slides makes on-brand decks from notes, reports, or an existing conversation with Claude. Dev can build the deck from his report and notes, then export it to PowerPoint or PDF for the meeting.

On Team and Enterprise plans, Claude Slides has its own setting in Organization settings > Artifacts. An administrator who manages access should check that setting specifically when making Claude Slides available to people like Dev.